After every failure, a platform engineer adds another rule and another check around his coding agent, and he has started to suspect the scaffolding is now the problem. Hyosup Bae, Director and Head of Build Center at LG CNS, warned about exactly this. "Trust the model," he advised. "Building an overly thick harness to prevent every possible failure constrains the model's performance and increases token consumption." A harness is the orchestration layer a team builds around the model. LG CNS keeps its harness around Claude Code thin and multi-layered, with lightweight layers for three jobs: validation, context scoping and quality checks. The design is meant to preserve Claude's ability to reason while providing the stability that enterprise projects require.